**If I never set `prefix_mismatch_behavior` on Claude Fable 5.2, what do I get, and what should my dashboards watch?**

You get the default, `"error"`. When your code changes `system`, `tools`, or earlier messages mid-conversation and then sends thinking blocks back, the request fails with a 400 error. Keep that default if a mismatch can only mean a bug in your code.

The alternative, `"drop_block"`, discards the affected blocks and continues without that reasoning. It requires the `thinking-binding-controls-2026-08-01` beta header. In production, use it only as a stopgap while you fix the edits, because dropping blocks can raise output tokens.

For monitoring, track the 400 errors or the entries in `input_transformations`, the field that lists dropped blocks.